The Desert Rose theme file, `skills/theme-factory/themes/desert-rose.md` in Anthropic's anthropics/skills repository, names five uses under its heading "Best Used For". According to the file, the theme works best for fashion presentations, beauty brands, wedding planning, interior design and boutique businesses. Desert Rose is part of the repository's theme-factory skill and relies on dusty, muted tones.